# How to keep Claude's web search and web fetch tools ZDR eligible

These steps apply to the Claude Messages API (`/v1/messages`) under zero data retention (ZDR): either Legacy ZDR or Enterprise Frontier Safeguards ZDR (EFS ZDR, in beta, rated for `api.anthropic.com` only).

**1. Check the tool version.** Both the `web_search` and `web_fetch` tools are rated ZDR eligible, but newer versions lose that status by default. `web_search_20260209`, `web_fetch_20260209` and all later versions use dynamic filtering, which relies on code execution and is eligible for neither ZDR nor HIPAA readiness.

**2. Turn dynamic filtering off.** Set this field on each affected tool:

```json
"allowed_callers": ["direct"]
```

**3. Look for code execution elsewhere in the request.** Programmatic tool calling, which uses the `code_execution` tool, runs on code execution containers and retains data for up to 30 days. It is ineligible for ZDR and for HIPAA readiness.

**4. Treat HIPAA readiness as a separate check.** The two web tools differ here. Web search is HIPAA eligible, except that `web_search_20260209` and later are ineligible by default until dynamic filtering is off. Web fetch is not HIPAA eligible. An organization with HIPAA readiness enabled must not send protected health information through it, and a request that succeeds doesn't prove coverage.

**5. Account for the sites being fetched.** Fetched content comes back in the API response, but website publishers might keep request data, such as fetched URLs and request metadata, under their own policies.

For Legacy ZDR, a "Yes" rating extends to a Covered Model (a model that otherwise requires 30-day retention) only if the organization qualifies to use that model under Legacy ZDR.